**Handling a host's request to unmute in a Zoom Video SDK web app**

A session host can ask the current user to unmute their audio. The Zoom plugin's example for the Zoom Video SDK for Web responds by displaying a prompt to unmute, after writing the request's `payload.reason` to the console. The guide places this among the audio events it calls essential for any Video SDK application, and the request reaches the app as the `host-ask-unmute-audio` event.

```javascript
client.on('host-ask-unmute-audio', (payload) => {
  console.log('Host requested unmute:', payload.reason);
  showUnmutePrompt();
});
```